Conference attendees chat with a schedule assistant that stamps the current time and room changes into its standing instructions before each Claude API call. On a Claude model with preserved thinking, a follow-up request fails with `The block is bound to a different conversation`.

The app sent a thinking block from an earlier response back after changing the system prompt. On models with preserved thinking, that edit makes the block invalid to return, and so does changing the tools or any message that comes before the block.

To rescue a chat already in this state, drop the invalid thinking blocks and continue the conversation. To keep the error from recurring, append updates instead of editing what was already sent: the original system prompt stays as it was, and each room change is added as new content at the end.